**How to plan enablement for a Claude Enterprise rollout**

Claude Academy's enterprise admin guide divides an Enterprise plan rollout into technical setup, launch, enablement, and scaling adoption. Enablement is the third of those four phases. The steps below apply three practices that Claude Academy recommends to admins who want people to learn and adopt Claude.

**Step 1: Recruit champions.** List the organization's departments and recruit champions in each one. A champion is a team member who models real workflows with Claude, so that adoption is driven from inside the team. Because the recommendation is per department, a company with sales, finance, and engineering departments looks for champions in all three.

**Step 2: Sequence structured training for each cohort.** A cohort is a group of people onboarded together. For every cohort, put three kinds of session in sequence:

- kickoff sessions
- role-specific workshops
- office hours

The sequence applies to each cohort that is onboarded. When a second group joins later, it gets its own kickoff, workshops, and office hours.

**Step 3: Send the course catalog with the launch announcement.** Anthropic offers self-paced courses that team members can take on their own time. Include the catalog in the message that announces Claude to the organization, so that everyone has a place to keep learning. This step is tied to the announcement, so have the catalog ready while that message is being drafted.

At the end, the plan should name champions for every department, show a training sequence for every cohort, and contain a launch announcement that carries the catalog.